**Briefing: company settings and request routing in the Zip plugin for Claude**

**What it is.** The Claude Marketplace lists a plugin for Zip at claude.com/marketplace/plugins/zip. In the listing's words, Zip is "the AI for Procurement platform." Its headline use is looking up purchase requests, approvals, vendors, purchase orders and invoices in Zip without leaving Claude.

**What it covers beyond transactions.** The plugin also reaches the configuration of a company's Zip account. According to the listing, a user can have Claude do three things in this area:

- Search the catalog.
- Browse departments, locations, GL accounts, categories and other company settings. GL stands for general ledger, the set of accounts in which a company records its finances.
- Inspect workflow configurations and intake forms to see how requests are routed.

**Tools named for settings and configuration.** Tools are the named operations that the plugin offers Claude. Sorted here by what their names refer to, the listed ones in this area include:

- Organization: `get_department`, `get_location` and `get_permission_group`.
- Accounting and classification: `get_gl_account`, `get_item_account`, `get_category`, `get_expense_category` and `get_currency`.
- Fields and lookups: `get_field`, `get_options_for_field`, `get_lookup` and `get_lookup_option`.
- One further entry: `get_context_library`.

**Sample questions.** A new finance analyst learning how the company has set up Zip could ask Claude which departments and locations exist, or which GL accounts are available. The same analyst could ask Claude to inspect an intake form and a workflow configuration to learn how requests get routed.